Contractors using a home-renovation estimator toggle between rough ballparks and room-by-room breakdowns during one long chat. The developer rewrites the opening instructions on each toggle, which changes the start of every later request and disturbs the cached prefix.

On the Claude API, Anthropic's orchestration mode example avoids this. An orchestration mode is a session-level switch that makes parallel subagents the default for substantive work. The example flips it with mid-conversation system messages: one on entry, a one-line refresher every several turns, and an exit notice. The top-level `system` field never changes, so the cached prefix stays intact.

For the estimator, that means fixing the `system` text once and adding a system message whenever the contractor toggles. Check support first, since mid-conversation system messages are available only on certain models and platforms. Room-by-room fan-out also multiplies token usage.